**Using a different model for a single Slack thread**

To move one Slack conversation thread onto Claude Opus 5.5 while leaving the rest of the channel alone, tell Claude so inside that thread. Any natural phrasing that names the model serves, for instance:

```text
@Claude switch to Claude Opus 5.5 for the rest of this thread.
```

This is Claude Tag's in-thread model switch, available on Team and Enterprise plans. If the goal is to alter what future threads start on, the right tool is the channel's default model.